PopHIVE is a plugin in the Claude marketplace, listed at claude.com/marketplace/plugins/pophive under the tagline "Yale's harmonized US public health surveillance data." It provides harmonized US public health surveillance data from the Yale School of Public Health. The listing includes an "Add to Claude" link, and it invites questions about disease activity, chronic disease prevalence, injury trends and childhood vaccination coverage across US states and counties.